**How do I read, change or remove the survey attached to a Zoom meeting?**

Everything goes through one path in the Zoom Meetings API, `/meetings/{meetingId}/survey`, and the HTTP method picks the action. A GET retrieves the meeting survey (`meetingSurveyGet`), a PATCH updates it (`meetingSurveyUpdate`), and a DELETE removes it (`meetingSurveyDelete`). These three operations form the Surveys tag in the Meetings reference of the Zoom plugin for Claude (anthropics/knowledge-work-plugins). The meeting survey report is a different operation: it lives at `GET /report/meetings/{meetingId}/survey` under the Reports tag, with operation ID `reportMeetingSurvey`.